Not every Claude feature is available everywhere Claude can be called, so a way of cutting spend may be off the table for a given codebase. The code could be aimed at Foundry, Vertex, Bedrock, Claude Models on Google Cloud (Anthropic managed), Claude Platform on AWS or the first-party Anthropic API. Determining which of the six applies is the platform check, made while the `/claude-api cost-optimize` workflow defines its scope.